**Three roles of `mcp-tunnel` on Kubernetes**

`mcp-tunnel` does three jobs in the default Kubernetes install of a Claude Enterprise MCP tunnel. It is the Helm name in `helm upgrade mcp-tunnel`, the namespace in `-n mcp-tunnel`, and the deployment in `deployment/mcp-tunnel`. Two of the roles appear in this command:

```bash
kubectl -n mcp-tunnel rollout status deployment/mcp-tunnel
```

An install that has another install name substitutes that name for `mcp-tunnel` in each of its steps and commands.